**How to define a prompt in a Python MCP server**

In the Model Context Protocol (MCP), a prompt is a pre-built instruction template that a server offers to clients. These steps add one to a Python server. They assume that the server object `mcp` and `Field` are already in scope.

1. Import the message types with `from mcp.server.fastmcp.prompts import base`. You will use `base.Message` in the return annotation and `base.UserMessage` to wrap the prompt text.
2. Decorate a function with `@mcp.prompt`, passing a `name` and a `description`. If you have defined MCP tools or resources in Python, the decorator pattern will look similar.
3. Declare each argument with a `Field` description.
4. Build the prompt text as an f-string, so that the argument values are inserted into it.
5. Return a list of messages.

```python
from mcp.server.fastmcp.prompts import base

@mcp.prompt(
    name="format",
    description="Rewrites the contents of the document in Markdown format."
)
def format_document(
    doc_id: str = Field(description="Id of the document to format")
) -> list[base.Message]:
    prompt = f"""
Your goal is to reformat a document to be written with markdown syntax.
The id of the document you need to reformat is:
<document_id>
{doc_id}
</document_id>
"""
    return [
        base.UserMessage(prompt)
    ]
```

6. Test the prompt in the MCP Inspector before deploying it. The Inspector displays exactly the messages that will be sent to Claude, with variables such as `doc_id` interpolated into the template. Read that output and confirm that the prompt looks correct before users start relying on it.